For investment analysis, valuation and risk assessment with Claude, Anthropic's claude-cookbooks repository on GitHub offers a custom skill that combines four capabilities: discounted cash flow (DCF) analysis, sensitivity testing, Monte Carlo simulations and scenario planning. The document that defines it is headed "Financial Modeling Suite". The skill's name is `creating-financial-models`, and its file path in the repository is `skills/custom_skills/creating-financial-models/SKILL.md`.